**Reading a `-32001` error from an MCP server**

A JSON-RPC error with code `-32001` from an MCP server over Streamable HTTP tells the client that header validation failed: a mirrored header disagreed with the body, or a required header was absent or malformed. The value sits in the `-32000` to `-32099` block of implementation-defined server errors. SEP-2243, created 2026-02-04, names this code `HeaderMismatch` and makes returning it mandatory for Model Context Protocol servers that reject a request on these grounds. Changes made after that proposal became Final appear only in the current MCP specification and its changelog.